To catch everything a supplier left out of a bid, Claude walks through the mandated fields one at a time rather than relying on whatever catches the eye: quality clause acceptance, validity, MOQ (minimum order quantity), tooling ownership, a tooling price or a statement that none is needed, first article and production lead times from a named event, currency, and the unit price at each quantity break. Anything not supplied is named in `fields_missing`. A bid with a field absent or in a different shape is `off_format` under the supplier-quote-request skill of Claude for Manufacturing.